Lower input token costs through cache hits are one possible priority for a conversation that carries earlier thinking; room in the context window is another. Retaining `thinking` blocks serves the first, because the prompt cache survives. Removing them serves the second, at the price of invalidating the cache at the point of removal. On the Claude API, the control for this decision is the `keep` parameter of thinking block clearing (`clear_thinking_20251015`), a beta context editing strategy enabled by the `context-management-2025-06-27` header.